**Writing an incident bot in Python for Claude Enterprise. What should it do before it touches anyone's spend limit?**

Have it read the member's current cap and record it, because the rollback after the incident depends on that value. The Spend Limits API returns the effective limit, meaning the one that currently applies to the member:

```python
client = anthropic.Anthropic()

rows = client.beta.organization.spend_limits.effective.list(
    user_ids=["user_01AbCdEfGh"], period=["monthly"]
)

for row in rows:
    if row.scope.type == "user":
        print(row.scope.user_id, row.amount, row.period_to_date_spend)
```

Each row carries `scope`, `amount` (the cap) and `period_to_date_spend`. Monetary values are decimal strings in minor units such as cents, and a `null` amount means unlimited. The call sits in the Python SDK's `beta` namespace and needs an Enterprise Admin API key with the `read:spend_limits` scope.